**Fetching the next page of Bedrock memory stores without losing filters**

Filters such as `include_archived` or `created_at[gte]` must be resent with every request when paging through Claude memory stores on Amazon Bedrock, since the pagination cursor does not remember them. The cursor is an opaque string: take it from `next_page` in one response and send it in the following request alongside the same filters. On the beta List Memory Stores (Amazon Bedrock) endpoint, the query parameter that receives it is `page`.

```
GET /anthropic/v1/memory_stores?include_archived=true&page=page_N
```